Built-in auto mode rules that you haven't replaced remain active after Claude Code saves a generated draft containing rule entries. For every `hard_deny`, `soft_deny`, or `allow` list that gains entries from the draft, Claude Code puts in the marker that preserves the classifier's built-in rules, unless you previously wrote an `allow` list that omits it. That marker is the string `"$defaults"`, and this reconciliation happens when you accept the output of `/auto-mode-setup`.